**Editing `synthetic.conf` safely**

*I'm nervous about touching `/etc/synthetic.conf` to set up memory stores for a self-hosted Claude Managed Agents worker (beta) on macOS. What should I check first?*

View the file with `cat -et /etc/synthetic.conf`, which prints tabs as `^I` and line ends as `$`. Finding `mnt^ISystem/Volumes/Data/mnt$` means the line exists, so skip adding it. A different line beginning with `mnt` means something else defines `/mnt`, and you should stop. When the final line lacks `$`, first run `echo | sudo tee -a /etc/synthetic.conf`. An empty or missing file is fine. Then append:

```bash
printf 'mnt\tSystem/Volumes/Data/mnt\n' | sudo tee -a /etc/synthetic.conf
```

The `\t` supplies the required tab between the columns. Every run appends one more line, so run it a single time.